Three instructions in a row can produce a single, unified answer from a Claude Managed Agents agent. The behavior comes from message queuing, in which user events are held on the server and handled in sequence. The TypeScript below relies on two helpers of the app's own, one to open the session's event stream and one to send a message:

```ts
const stream = await openStream(sessionId);
await sendMessage(sessionId, "Summarize the README");
await sendMessage(sessionId, "Actually also check the CONTRIBUTING guide");
await sendMessage(sessionId, "And compare the two");
```

Read `stream` for the response. Messages get a 400 during a budget pause or while a call awaits the client, though async tools usually relax the second case.